**The encryption key for our self-hosted Claude Managed Agents server is already in a Kubernetes Secret. Why would I save it anywhere else?**

Because a restored database can't do without it. The server encrypts the credentials that it stores with `CMA_STORE__CREDENTIALS_ENCRYPTION_KEY`, and after a database restore that same key is required. The `cma-server-keys` Secret that holds it lives in the cluster, so a second copy belongs somewhere outside the cluster.

During the install, the key is generated into a shell variable with `ENCRYPTION_KEY=$(openssl rand -base64 32)`. Print it after creating the Secrets and store the output:

```bash
echo "$ENCRYPTION_KEY"
```